A university IT group charges departments for Claude through a script that looks up each workspace's name. The script crashes on one entry whose workspace ID is missing, and the totals come up short when that entry is skipped.

That entry is the default workspace. In reports from the legacy Usage and Cost API for Claude Console organizations, usage and costs attributed to the default workspace carry `null` as their `workspace_id`. This holds for usage from `/v1/organizations/usage_report/messages` and for costs from `/v1/organizations/cost_report`.

Other workspaces have IDs that look like `wrkspc_01JwQvzr7rXLA5AGx3HKfFUJ`. When the script requests costs with `group_by[]=workspace_id`, it should map `null` to a label such as "Default workspace" before looking up names for the rest. The amount then stays in the chargeback total and can be assigned to whoever uses the default workspace.